The Turf plugin, listed in the Claude marketplace, brings three infrastructure operations into Claude Code: plan, apply and destroy. These operations work on the user's Terraform-compatible configurations. Turf itself is a self-hosted, autonomous infrastructure-as-code tool that is built on OpenTofu, and its listing presents Claude Code as the place from which the three operations are run.